**Refusal categories in traces and automatic spend-limit approvals (PHP)**

A PHP application that traces its Claude calls with OpenTelemetry got the category of a refusal on the client's spans on 2026-12-14, when version 1.21.0 of the Anthropic PHP SDK was released. Spend-limit increases that were approved automatically also became reported in that version. Project tag keys received a new field as well, named `allow_on_chats_and_sessions`.